**Deleting a vault credential from the command line with an API key**

Someone holding an Anthropic API key, a vault ID and a credential ID can remove that credential from a shell. The command sets the method with `-X DELETE`, adds the version and beta headers, and puts the key in the `Authorization` header:

```bash
curl https://api.anthropic.com/v1/vaults/$VAULT_ID/credentials/$CREDENTIAL_ID \
    -X DELETE \
    -H 'anthropic-version: 2026-10-21' \
    -H 'anthropic-beta: managed-agents-2026-04-01' \
    -H "Authorization: Bearer $ANTHROPIC_API_KEY"
```

This request reaches the Claude API's beta Delete a Credential endpoint.